A well-behaved client should not lose its poll subscription in the pause between two `events/poll` calls. For that reason, SEP-3415 (the MCP Events Extension, created 2026-10-05) advises in its non-normative SDK guidance that the lease on a poll subscription SHOULD by default last a small multiple of the `nextPollMs` value the server typically uses. Authors can configure the window. The example Python SDK sets five minutes through the `MCPServer` argument `poll_subscription_ttl`.

```python
server = MCPServer(poll_subscription_ttl=timedelta(minutes=5))
```